**Coordinates or references: which browser actions accept which target in Anthropic's beta Messages API**

Browser actions in the beta Messages API (`/v1/messages`) have two ways to point at part of a page. A `BetaBrowserCoordinateTarget` names a point: `type` is `"coordinate"`, `x` counts pixels from the viewport's left edge, and `y` counts pixels from its top edge. Neither number can go below 0, and both use the frame of a full-viewport screenshot. A `BetaBrowserRefTarget` names an element by a reference from a prior `read_page` or `find` result. The union of these two types is `BetaBrowserClickTarget`.

| Action | What it does | Accepted target |
|---|---|---|
| `scroll_to` | Scrolls an element into view | Element reference only |
| `file_upload` | Sets a file-input element to one or more files | Element reference only |
| `left_click_drag` | Presses at `from`, drags to `target`, releases | Coordinates only, at both ends |
| `hover` | Moves the cursor without clicking | Either kind |
| `middle_click` | Middle-clicks | Either kind |
| `double_click` | Double left-clicks | Either kind |
| `triple_click` | Triple left-clicks, typically selecting a line or paragraph | Either kind |

The two reference-only actions differ in what else they need. For `scroll_to`, the `target` and an optional `tab_id` are the whole input. For `file_upload`, `tab_id` is likewise optional, but the input is incomplete unless at least one of `paths` or `document_ids` accompanies the target.

The two target forms look like this:

```json
{ "type": "coordinate", "x": 320, "y": 180 }
```

```json
{ "type": "ref", "ref": "ref_7" }
```

The first form suits `left_click_drag`, the second suits `scroll_to`, and `hover` works with both.